Before his team connects their agent to an outside service, Tomasz, a cloud administrator at a furniture manufacturer, asks a practical question: which setting decides what information goes out of their Azure environment? He would also like the rollout to work without several rounds of trial and error.

Both points come up in "Claude in Microsoft Foundry: Tool Integrations in Practice," an on-demand webinar about Claude in Microsoft Foundry hosted on Azure. The MCP connector is the integration through which an agent calls an external tool, and according to the webinar, the connector's scoping controls what data leaves a user's Azure environment. The session explains how that scoping works. It also covers the setup checks that get all five tools running correctly the first time: tool search, the MCP connector, web search, web fetch, and structured outputs.